Asking Claude a question about a PDF through the Messages API means building a user message whose content is a list of two blocks, the file first and the question second. With `base64_string` holding the PDF encoded as base64 text, the Python structure looks like this:

```python
content = [
    {
        "type": "document",
        "source": {"type": "base64", "media_type": "application/pdf", "data": base64_string},
    },
    {"type": "text", "text": "What's in this document? Answer in a single sentence."},
]
messages = [{"role": "user", "content": content}]
```

The first entry, the one that holds the file, is a content block of type `document`, and the second is a block of type `text`.